An identity engineer named Yuki couldn't work out which recipient value her OAuth server should expect in Claude's tokens. She tried the server's host name, and the grant was rejected.

For an authorization server connected through Claude Tag's federated agent access, the token's audience claim, `aud`, depends on what was entered at connection time. If an issuer identifier was given, `aud` holds it exactly as typed. If that field was left empty, `aud` holds the token endpoint URL exactly as registered. Either way the claim is an array with one element rather than a plain string.

Yuki doesn't need to guess. The **Audience** row of the **Connect an authorization server** dialog shows the value, and she configures her server to expect it.